**I set MAX_MCP_OUTPUT_TOKENS really high, so big MCP results should come through whole. They still end up in a file. Why?**

A second limit is involved. In the Claude Agent SDK, `MAX_MCP_OUTPUT_TOKENS` changes the 25,000-token limit on MCP (Model Context Protocol) tool output, above which a successful result with no image content is saved to a file. It has no effect on the character limit.

A successful text result longer than 50,000 characters is saved to a file regardless of the token limit, unless the tool declares the `anthropic/maxResultSizeChars` annotation. The MCP server declares that annotation for its tool. Without it, raising the environment variable won't keep text results over 50,000 characters out of a file.